Three limits are worth knowing before you enable request logging for Claude Platform on AWS. First, the setup lives in your AWS account. Second, turning it on doesn't widen access: neither Anthropic nor AWS can reach your content past what billing and operating the service require. Third, coverage stops at the AWS gateway, so a Claude Console request sent straight to Anthropic is outside it, while anything passing through the gateway can be captured. The service doing the logging is AWS CloudTrail.